An online bookstore generates product blurbs in Java by calling Claude inside lambdas that loop over its catalog. The developer has met libraries that forced a try/catch into every lambda, so he has prepared a wrapper that catches and rethrows. To his surprise, the code compiles without it.

The Anthropic Java SDK does not use checked exceptions, the kind that the compiler requires a method to catch or declare. Four drawbacks lie behind the choice. Checked exceptions are verbose to handle. They encourage error handling at the wrong level of abstraction, where nothing can be done about the error. They are tedious to propagate, and they work poorly with lambdas, both because of the function coloring problem.

For the bookstore, the rethrowing wrapper can go. Errors from Claude calls can be handled at a level where the batch job is able to act on them.